**Finding the `aws_role` object in an archived-agent response**

Two IAM role ARNs appear in the sample reply to archiving a Claude Managed Agents agent on Amazon Bedrock. One is `arn:aws:iam::111122223333:role/ExampleAgentRole`, stored under the key `role_arn` in an object whose `type` is `"aws_role"`. The other sits under `arn` inside `created_by`. In the example response of the beta Archive Agent endpoint, the field that holds the `aws_role` object is `execution_identity`.